**After I reorganized our Claude allowlist across several headers, requests started failing with "Malformed anthropic-allowed-org-ids headers". What should I look at?**

Check three things, because this 400 error from Tenant Restrictions (Claude's network-level access control for Enterprise plans and Console organizations) has three causes.

First, the `;n=K` value may be invalid. It is appended to the base `anthropic-allowed-org-ids` header to declare the total number of header lines, and K can be at most 10.

Second, a continuation slot may be missing or extra. With `;n=3`, the proxy should send the base header plus `anthropic-allowed-org-ids1` and `anthropic-allowed-org-ids2`.

Third, the allowlist may exceed 500 UUIDs. That limit counts all header lines together, so splitting the list does not raise it.